**Splitting money tasks between two finance staff**

At a regional publisher on a Claude Enterprise plan, an accounts clerk named Wen needs to see invoices each month, while the controller, Abigail, must update the payment method and add seats when editors are hired. So far both have emailed the Owner.

The Billing admin permission handles both jobs through two custom roles, configured on the Permissions tab in Organization settings > Roles.

Wen's role gets "Can view," which shows plan details, seat counts, invoices, billing addresses, and usage spend in read-only form. Abigail's role gets "Can manage," which includes that view and lets her change seats, update payment methods, edit billing addresses, and configure spend limits and extra usage.

The Owner assigns each role to a group containing the right person and sets both members' roles to "Custom." Changes may take up to 15 minutes to apply.